**Select roles to exclude** is the placeholder text of the role selector that builds the exclusion list for Inference hooks, the Claude Enterprise feature that holds requests for an AI security server's verdict. You use it with **Limit by role** turned on. It lists only custom roles that your organization created, and built-in roles aren't offered. Holding an excluded role isn't enough to skip inspection: the member must also be set to **Custom roles**. The exclusion covers that user's interactive sessions.